The ten-claim insurance adjudication eval in the Claude Cookbook cost optimization guide (August 9, 2026) tested a Claude API agent at several model and effort settings, with two trials each. Effort scales the thinking and tool-use tokens that a model spends. The guide's Opus model scored 10/10 in both trials at high, medium and low effort, and its Sonnet model did the same at high and medium. Sonnet at low effort was the first rung to slip, scoring 9/10 in one trial and 8/10 in the other.